**What `claude_plugin_archive_accessed` marks**

Seeing `claude_plugin_archive_accessed` in the Activity Feed, the Compliance API's record of events in a Claude Enterprise organization, means a plugin's files were downloaded from a member's personal marketplace. It stands alone among reads: no other read call in the Admin API's Plugins API can be recorded there. Listing or retrieving plugins, versions and marketplaces, and listing installation settings or shares, produce no feed entry.